"Tags on surrounding prose get lost; tags on the load-bearing digit do not." For that reason, a Claude for Legal skill that outputs a back-pay figure should place `[verify — consult wage-and-hour counsel before asserting or paying]` on the same line as the figure, and a skill that outputs a date should put `[model calculation — verify against the notice clause]` right beside it. The contributing guide in anthropics/claude-for-legal calls these provenance tags and directs that they go on numbers rather than paragraphs.